**Q: Apart from the Socratic drill, does the law-student plugin's flashcards skill tie into anything else in the plugin?**

It connects to two more skills in the law-student plugin, which is part of Anthropic's claude-for-legal repository.

The first is outline-builder. After an outline has been built or extended, Claude is to offer to generate flashcards from the new material.

The second is bar-prep-questions. Bar prep subjects where your flashcard stats are poor weight higher in MBE drilling, so weak results on a subject's cards lead to more emphasis on that subject in the MBE practice.

These sit alongside the link to `/law-student:socratic-drill`, which receives cards that have been wrong two or more times.